The /grant-reporting skill in Claude for Nonprofits, used in Claude Cowork, drafts a report to a funder on a grant. Claude reports outcomes against each goal in the award letter and spending against each budget line. Every figure is taken from the organization's documents with the source cited, and Claude shows its work for any figure it calculated. Before submitting, the user should make sure the figures in the draft match the program and financial records.